Following hiring trends, funding rounds, company news or industry trends for a set of companies, or getting a daily Slack digest, is handled in the Deepline plugin by a single skill. It works across a watchlist of companies and tracks their account signals. The Claude marketplace listing for Deepline calls this skill account-signals.